A two-person outdoor gear shop runs a chat assistant that helps shoppers find products, and the owner now wants it to answer questions about orders too, without starting over. If the assistant is built on the reference packages in the GitHub repository anthropics/commerce-agents, the commerce-builder Claude Code plugin has a command for this. `/add-commerce-flow <flow-name>` adds one shopping or merchant flow to an existing commerce agent. A flow is one area of work, such as order care for shoppers or pricing for merchants. The command does three things: it copies the flow's skill from the reference, wires the tools that the flow calls, and authors the flow's first eval cases. For order questions the owner types:

```
/add-commerce-flow customer-care
```

The plugin installs with:

```bash
claude plugin marketplace add anthropics/commerce-agents
claude plugin install commerce-builder@claude-commerce-agents
```